Connectors in the anthropics/financial-services repository are MCP (Model Context Protocol) servers that wire Claude to a firm's data, such as terminals, research platforms and document stores. All of them are centralized in the core financial-analysis plugin, configured in `plugins/vertical-plugins/financial-analysis/.mcp.json`, and shared across the other plugins. Using a connector is not always free of prerequisites: MCP access may require a subscription or an API key from the provider.